Running `claude --cloud` in a terminal starts Claude Code work that executes away from the developer's own machine. The same kind of work can be launched from claude.ai, the desktop app, the mobile app, or a cloud scheduled task. What these have in common is the place of execution, which is not the developer's machine, and Claude Code's name for any such session is a cloud session.